**Q: I get the theory of RAG, but could someone walk me through a concrete case? What does Claude actually receive?**

Take a Retrieval Augmented Generation (RAG) system built over a financial report that has been split into chunks. A user asks, "What risk factors does this company have?" The system identifies and retrieves the "Risk Factors" chunk, then builds a prompt that holds the question and the relevant content, for example in `user_question` and `financial_document` tags:

```
<user_question>
What risk factors does this company have?
</user_question>

<financial_document>
...text of the Risk Factors chunk...
</financial_document>
```

Chunks that aren't relevant to the question are left out. Claude gets focused context about the company's risks instead of the entire report.